`store.control_database_url` is an optional connection string for the upkeep connections of a self-hosted Claude Managed Agents server, which are the database connections the server makes for itself, such as its heartbeat. The matching environment variable is `CMA_STORE__CONTROL_DATABASE_URL`. When you leave it unset, it has the same value as `store.database_url`, the main PostgreSQL connection string. It applies only to servers with `store.backend: postgres`.